`active_seconds` appears in two places on a Claude Managed Agents (beta) session, with different meanings. In `usage`, it is the cumulative time during which at least one thread was running, with overlapping activity from concurrent threads counted once. The session's runtime cost is priced on that duration. In `stats`, `active_seconds` adds up each thread's own active time, so overlap is not collapsed.